**Installing claude-tag-plugins**

The claude-tag-plugins repository is set up for Claude Tag (@claude) in two steps. The repository is first added as a plugin marketplace, and each wanted service is then installed from it by name.

```bash
# Add the marketplace first
claude plugin marketplace add anthropics/claude-tag-plugins

# Install the services you use
claude plugin install jira@claude-tag-plugins
claude plugin install datadog@claude-tag-plugins
```

After installation, the skills that the plugins contain activate automatically when they are relevant.